The `--state` file of `axt-verify`, Anthropic's verifier for the beta Access Transparency transparency log, holds what earlier runs have verified. A parent organization keeps separate state for each child organization and runs a separate verification for each one. This applies even though a single parent-organization key can read every enrolled child's log. A state file that belongs to another origin (the fixed string identifying one organization's log) is a configuration error, and `axt-verify` exits with status `2`.